A USD 15.20 gap between a PayPal settlement of USD 500.00 and a QuickBooks deposit of USD 484.80 is not a reconciliation error. In this example it is PayPal's 3.04% processing fee. Such gaps arise because PayPal's transaction report lists the gross sale, whereas QuickBooks often holds the deposit net of fees, so a gross-to-net comparison always differs by the fee. The example comes from the gotchas reference of month-end-prep, a skill in Anthropic's small-business plugin.